**Rivet SDK skill: a warning about sample README ports**

The Rivet SDK skill in the partner-built Zoom plugin for Claude warns about ports in the Zoom Rivet sample READMEs. Some README commands imply a single port, but the module receivers may actually use `base+1` or per-module ports. The skill files this under contradictions and drift, since the commands in the README and the ports used by the receivers can disagree.